**Members still see the old version after a repository update**

An update pushed to a plugin's repository may never reach members. When content scanning is on and the update holds files that the scan cannot check, it is skipped if the problem is found while syncing, so the served version does not change. A plugin appearing in the marketplace for the first time takes another route: it gets stored, its scan finishes as `errored`, and members are not given it. Both outcomes belong to plugin marketplace synchronization in Claude Enterprise.